A volunteer named Tobias looks after the online presence of a community theatre. The chores are scattered: keeping the web address registered, adjusting where it points, getting the certificate, forwarding mail sent to the theatre's address, and hosting a simple site. He asks whether one connection to his assistant could cover all of it.

The Porkbun plugin for Claude covers that range. Its Claude marketplace listing describes it this way: "Register and manage domains, DNS, DNSSEC, SSL, email forwarding, the marketplace, static hosting, and webhooks through the official Porkbun API." That gives eight areas in one plugin, all handled through Porkbun's official API. Tobias can add it from the listing with "Add to Claude" and handle the theatre's domain, DNS, SSL, email forwarding and static hosting needs from his assistant.